Failed writes of Sealed Safety Data (encrypted prompts, responses, and model reasoning) to Amazon S3 follow a set course in Enterprise Frontier Safeguards, a beta feature. Anthropic retries for a limited time and doesn't redirect the data to Anthropic-managed storage. Data that hasn't reached your bucket is then deleted. The deletion comes about 72 hours after the request on Claude Platform, while any other platform can see it as early as about a day after the request. Tell your Anthropic account team as soon as you notice a failure.